**Question:** I'm new to the Anthropic Go SDK. Our organization has a telemetry destination, and I need to manage which workspaces are tied to it. Where do those calls live?

**Answer:** Use the beta service `client.Beta.Organization.TelemetryDestinations.Workspaces` in anthropic-sdk-go. It is nested under the telemetry destinations service and has three methods:

- `List` returns the workspaces of a given telemetry destination.
- `Add` adds a workspace to a destination.
- `Remove` takes a workspace off a destination.

All three work with paths beginning /v1/organizations/telemetry_destinations/{destination_id}/workspaces. This nested service has no `Get` or `Update` method, so listing, adding and removing are the full set of operations. The destination itself is created and changed one level up, on `client.Beta.Organization.TelemetryDestinations`.